# The browser toolset entry and its `configs` object

The browser use tool lets Claude navigate and act on webpages in a browser that your application runs. It is a client toolset: one entry of type `browser_toolset_20260801` in the `tools` array of a Messages API request supplies many member tools, and your executor (the code that drives the browser) carries out each call. The tool is stable on the Claude API and is not currently available in Claude Managed Agents.

Apart from `type`, the entry accepts three fields: `configs`, `cache_control`, and `allowed_callers`. Per-member settings live in `configs`, an object whose keys are member names. Each value takes two fields.

**`enabled`** decides whether Claude is offered the member. It defaults to `true` for 27 members and to `false` for the four optional ones: `file_upload`, `javascript_exec`, `read_console`, and `read_network`.

**`defer_loading`** decides whether the toolset's definition is deferred for tool search, and it defaults to `false`. Although the field is written per member, it has to resolve to one value across all enabled members. If the optional four stay off, deferring the toolset means setting `defer_loading` on each of the remaining 27.

Because an omitted member keeps its default, `configs` needs to hold only the changes. Consider an executor that can read the console but has no low-level pointer control and cannot hold keys down:

```json
{
  "type": "browser_toolset_20260801",
  "configs": {
    "read_console": { "enabled": true },
    "left_mouse_down": { "enabled": false },
    "left_mouse_up": { "enabled": false },
    "hold_key": { "enabled": false }
  }
}
```

This entry turns on one optional member and withholds three default ones. Members such as `navigate` and `read_page` are not mentioned and remain enabled, while `file_upload`, `javascript_exec`, and `read_network` remain disabled.